`/commercial-legal:renewal-tracker` and `/commercial-legal:amendment-history` are two commands in the commercial-legal plugin of Anthropic's claude-for-legal repository. The renewal tracker follows renewal deadlines, for example showing what is renewing in the next 90 days so that a cancel-by window is not missed. The amendment history command traces a clause across a contract's amendments; the plugin's own example is a contract with three amendments, where the user wants to see how the indemnity clause has evolved.